**Deciding between built-in fallback and hand-rolling the retry for refused Claude requests. Does the choice affect fallback credit?**

It affects who does the work of claiming it. Fallback credit on Claude Platform lowers the cost of retrying a refused request on another model: the part of the conversation that was already cached is billed at the cache read price, where the retry would otherwise be billed for writing it to the fallback model's cache.

Server-side fallback and client-side fallback both apply the credit for you. A retry that you write yourself has one extra step: take the token from the refusal and send it with the retry. That token is how the credit is redeemed, so include it in your retry code.